A ski rental business has closed for the season, and its manager, Anders, needs to switch off the winter ads on Google and Bing, turn the summer hiking ads back on, and lower the budget. He would like to do it from Claude, provided nothing is altered without his say.

The skill for this is `search-ads-manage`, part of the Windsor.ai for Search Ads plugin. It makes confirmed changes on Google Ads and Microsoft Ads (Bing Ads) through Windsor.ai. It can pause or enable campaigns, ad groups, ads and assets. It can also set budgets, bids, max CPC (the highest cost per click), target CPA (cost per acquisition) and ROAS (return on ad spend). Anders's list calls for pausing, enabling and setting a budget, all within its description, and both of his platforms are the ones it names.